**Decision guide: does PlaceCall fit this errand?**

PlaceCall, a plugin in the Claude marketplace on claude.com, has an AI caller phone US businesses to book a table, an appointment or a restaurant reservation, or to ask a question. The user approves every call and receives what the business said. Three questions help decide whether it suits a given task.

**Is the number one that PlaceCall will dial?**
The plugin calls only US phone numbers. Numbers in Indiana, Louisiana, Minnesota, Montana and Nebraska are excluded even though they are in the US. If the business's number is foreign or in one of those states, the errand has to be handled another way.

**Is the task of the kind it is built for?**
PlaceCall's listing describes using it to find out whether a place is open, to confirm a business's hours or availability, to ask a specific question, or to book a table. Checking whether a shop is open on a holiday, or whether a restaurant has room tonight, matches these uses.

**Are you set up to pay for it?**
Connecting requires a sign-in with Google or email, and that sign-in automatically creates a PlaceCall account holding free credits. Calls draw on prepaid credits from that account, and so do place suggestions.

When the number is in range, the task fits, and the account has credits, PlaceCall can make the call once you confirm it.